The engineers behind a recipe-planning app run everything else in their own cloud account, and they would like the data from their Claude workspace to land there too. One of them has sketched a script that copies each request and reply into a bucket after every call.

Customer-owned storage, part of the Enterprise Frontier Safeguards (EFS) beta, addresses where that data lives. It keeps a workspace's data in a bucket in the customer's own cloud account instead of in Anthropic-managed storage. The bucket can be on Amazon S3 or Google Cloud Storage. The team creates the bucket and an encryption key in its account and gives Anthropic access, through roles on S3 or through custom roles and grants to Anthropic's accounts on Google Cloud Storage. Anthropic then writes to that bucket.